`ask-caisey.md` in Anthropic's Claude for Financial Advisors plugin sets the test for an opening answer from CAISey, CAIS's assistant, about a household. The answer must name exactly one household, the one asked about, or say it found none by that name, which Claude returns as `NOTHING FOUND`. When the subject is an account, the answer must also name that account in the household it names. An answer naming another household, or giving figures without naming one, is `IDENTITY MISMATCH`. A question that names no household has no household to check, as its answer concerns the fund or topic asked about.